A construction firm's engineer has deployed a Claude Enterprise MCP tunnel, and an Owner has added the site-inspection tool as a custom connector. So far the engineer has only read pod status and logs. He wants to see the whole path work the way a project manager would use it.

The end-to-end test needs a member of the organization. That person opens their connector settings in claude.ai, locates the connector, and clicks **Connect** to sign in. Next, the member asks Claude to use one of the connector's tools, for example to look up the latest inspection for a site.

This tool call matters because nothing else proves that the tunnel's domain and certificate are correct. The engineer confirms the result by finding the `request completed` line in the `mcp-proxy` log within 2 minutes of the call.